# Code review: parsing Claude Platform OAuth failures in Python

This helper handles failed responses from the pushed authorization request (PAR) and token endpoints of Claude Platform OAuth, which is in beta.

```python
def classify(status, text):
    return json.loads(text)["error"]
```

**Comment 1.** The usual failure is a JSON body with `error` and `error_description`, and this code reads it. It would return `invalid_request` when a required parameter is missing or invalid: no `state`, no PKCE challenge, or a `user_profile_id` that isn't an active user profile in our organization.

**Comment 2.** It crashes on a body that isn't JSON. `auth.claude.com` can answer in another format when it rate-limits us, has an outage, receives an unknown `grant_type`, or gets a parameter that's too long. Without a string `error`, the HTTP status decides.

Suggested rewrite:

```python
import json

def classify(status, text, is_refresh):
    try:
        body = json.loads(text)
    except ValueError:
        body = None
    error = body.get("error") if isinstance(body, dict) else None
    if isinstance(error, str):
        return error
    if is_refresh:
        return "refresh_failure_procedure"
    if status == 501:
        return "do_not_retry"
    if status == 429 or 500 <= status <= 599:
        return "retry_with_backoff"
    return "request_fault"
```

The last four return values are our own labels.

**Comment 3.** Keep the checks in this order, because the first match wins. A refresh follows the refresh-failure procedure regardless of status. `501` means that Anthropic turned the endpoint off, so it must be tested before the `5xx` range that contains it.

**Comment 4.** The caller should send retries itself, since an HTTP client's automatic retries might not run for these responses. It must wait at least as long as any `retry-after` header says.